**A nightly report stopped reaching the file server**

Priya administers Claude Desktop on 3P for a logistics firm. A dispatcher's job sends a route summary to an internal server every night with nobody at the desk. After an app update, the summary stopped arriving.

The job is a scheduled task, and the server is a managed MCP server, a connector that administrators deploy to users' devices. In Claude Desktop 19.56994.0 or later, a scheduled task that runs on its own exchanges no files with such a server until its user approves. Files that come back inside a tool's result are the exception. Sending and saving each need their own approval, so approving uploads doesn't cover downloads.

Existing tasks fall under the rule too, so Priya should tell their users before she updates more devices. How the dispatcher approves depends on the value of `mcpScheduledTaskApprovalLifetimeDays`.